**`request_password_reset` in the sample `AuthSystem`**

`request_password_reset` belongs to the sample `AuthSystem` class in Anthropic's guide "Scaling agentic coding across your organization". Given an email that matches no user, it still returns success, with the message "Reset instructions sent if email exists". A comment in the code states the reason, which is to avoid revealing whether the email exists.

```python
user = self.db.get_user_by_email(email)
if not user:
    # Don't reveal if email exists or not
    return {'success': True, 'message': 'Reset instructions sent if email exists'}
```